Priya, a data engineer, has just finished a set of instructions that teaches Claude Code her team's warehouse conventions, and she wants a checklist before shipping it inside a plugin. The skill-development skill in Anthropic's plugin-dev plugin (repository anthropics/claude-plugins-official) says that validating a plugin skill differs from validating a generic skill. Its Step 5, Validate and Test, lists eight checks:

1. The skill directory is in `plugin-name/skills/skill-name/`.
2. SKILL.md has frontmatter with a name and description.
3. The description includes specific user queries as trigger phrases.
4. The body uses imperative/infinitive form, not second person.
5. SKILL.md is lean (~1,500-2,000 words), with detailed content in references/.
6. All referenced files exist.
7. Examples are complete and correct.
8. Scripts are executable and work correctly.

The fifth check tests progressive disclosure, meaning that detail stays out of the main file until it is needed.